**Q: I have three internal MCP servers behind one tunnel. How do I tell Claude which one to talk to?**

By hostname. With MCP tunnels on Claude Platform (research preview on the Claude API), every Model Context Protocol (MCP) server you expose receives its own hostname beneath your tunnel domain, such as:

```
docs.<your-tunnel-domain>
```

You can use such a hostname in two ways. For an agent, attach it to the agent in the Claude Console. For direct calls, pass it to the Messages API through the MCP connector. On your side, the tunnel's proxy reads the hostname on each incoming request and sends it to the matching server, so your three servers get three hostnames under one domain.